**Q: New to this. If my chat produces markdown and I send it to Goodnotes, I get a properly formatted document and not raw markup, right?**

Yes, that matches what Goodnotes claims. Its listing in the Claude marketplace says that Goodnotes renders markdown content as formatted rich text documents; the exact wording is "beautifully formatted rich text documents." Of the three tools that the listing names, `create_markdown_text_document` is the one whose name refers to markdown. The listing also describes the files that Goodnotes makes from AI conversations as editable Goodnotes files, and it says that ideas moved from the chat can be refined, annotated and shared in the Goodnotes app.